`isResizable` is a video customization flag in Zoom Meeting SDK Web Component View, the version of the Meeting SDK that embeds a meeting inside a container element of a web page. Setting it to `true` makes the embedded video resizable. It belongs in the `video` object under `customize`, the same object that holds `viewSizes` for the initial size.

```javascript
customize: {
  video: {
    isResizable: true
  }
}
```